Totals for a tag on the claude.ai spend page take in tags on chats and sessions, while an API report on the same tag may not. If a tagged session ran outside any claude.ai project, its usage shows no tag value in a report that reads only project tags. That is how reports by project tag behave in the Usage and Cost Analytics API (beta, Claude Enterprise only). A Claude Enterprise developer who wants chat and session tags counted uses the separate option for including them in a report.